Feature-flag fetching in Claude Code can be off for a developer even though the administrator meant only to disable telemetry. A single environment variable has both effects, so developers covered by an organization's managed settings stop fetching feature flags when those settings opt out of telemetry. That variable is `DISABLE_TELEMETRY`, delivered in the managed `env` block like this:

```json
{ "env": { "DISABLE_TELEMETRY": "1" } }
```